A business intelligence developer asks for October through January and finds the connector file-transfer totals surprisingly small. A second query, narrowed to one chat project, returns null for them.

Both results match how `connector_file_download_count` and `connector_file_upload_count` behave in `GET /v1/organizations/analytics/users`, the List User Activity endpoint that requires a Claude Enterprise plan and an API key with the `read:analytics` scope. These fields, which count completed connector file downloads and uploads, are measured from 2026-12-14 onward. A range beginning earlier covers only the days since that date, so her four-month total really spans about seven weeks.

The fields are null in four cases: the organization has a customer-managed encryption key, the row is filtered by project, no covered day was measured, or the value cannot be read for the request. Removing the `project_id` filter clears the cause of her second result.